An `availableModels` allowlist in Claude Code that excludes the model behind the `haiku` alias affects web page reading. That alias supplies the default model for the built-in subagent that fetches pages, and whenever the model is unusable, the subagent falls back to whichever model the starting conversation runs on. Picking the model explicitly is done by running all subagents on a single model. The subagent in question is `web-fetch`.